**I've been writing my skill like onboarding docs for a new human colleague. Is a person the reader I should have in mind?**

Not according to the skill-creator skill in Anthropic's financial-services repository. In Step 4 of its process, editing a newly generated or existing skill, it says to remember that the skill is being created for another instance of Claude to use. That shapes what goes in: include information that would be beneficial and non-obvious to Claude. The question to ask while editing is what procedural knowledge, domain-specific details, or reusable assets would help another Claude instance carry out the skill's tasks more effectively.